**Q: What ID do I pass to read my organization's compliance settings with the Anthropic Go SDK? And can I change them from Go too?**

You pass no ID at all. In the Anthropic Go SDK (anthropic-sdk-go), `client.Organization.ComplianceSettings.Get` takes only a `context.Context`, with no ID and no params struct, and sends GET /v1/organizations/compliance_settings. To change the settings, call `client.Organization.ComplianceSettings.Update` with a context and an `anthropic.OrganizationComplianceSettingUpdateParams` body, which sends POST to the same path. Both methods return `(*anthropic.OrganizationComplianceSettings, error)`. Watch the spelling: the params type uses the singular `ComplianceSetting`, while the service and the response type use the plural `ComplianceSettings`.

```go
current, err := client.Organization.ComplianceSettings.Get(ctx)

var body anthropic.OrganizationComplianceSettingUpdateParams // the changes to apply
updated, err := client.Organization.ComplianceSettings.Update(ctx, body)
```